Create requests get special treatment in the Anthropic Terraform provider (`anthropics/anthropic`): most of them aren't retried after a server error or a dropped connection. This is intentional. The object might already exist despite the failure, and sending the request again could produce a duplicate. Recovery is left to you, which means checking whether the object exists and importing it into Terraform state if it does. The rule covers most creates, not all of them.